A chat interface built on Claude Managed Agents may want words to appear on screen as the agent writes them. The default session stream does not give that effect, because assistant text is held back until its model request completes and is then delivered as one buffered `agent.message` event. The feature for showing partial text while the model is still generating is called live previews.